# Troubleshooting: An MCP Skill Will Not Load

These entries cover hosts and servers that use the MCP Skills extension (`io.modelcontextprotocol/skills`), protocol revision `2026-07-28` or later. A manifest is the list of a skill's file URIs, SHA-256 digests and byte sizes, which the host retains when it loads the skill.

**`skills/get` returns `-32602`.** This is the Invalid params error, and it is what an unknown URI produces. Loading stops there. Check the URI and the server it was sent to. A skill that is merely missing from `skills/list` is a different case, since an unlisted skill may still exist and a known URI loads without any listing.

**A file fails verification.** The host does not load or use the content, and the same holds when lookup fails or the user denies approval. If the manifest has changed, recovery takes a refreshed entry plus any required approval obtained again. Call `skills/get` for the refresh and read the entry from `result.skill`. It has the same shape as a `skills/list` entry and comes with `resultType: "complete"`, `ttlMs` and `cacheScope`.

**A new file is visible but the skill cannot use it.** The file may have appeared in a live `resources/directory/read` result, which lists a directory's direct children. Hosts MUST NOT let such a result extend the retained manifest or expose the new file as part of the skill. Refresh the entry and obtain any required user approval.

**The `SKILL.md` file is invalid.** It MUST open with YAML frontmatter that includes `name` and `description`. The last path segment of its parent directory MUST match `name`, so `skill://code-review/SKILL.md` needs `name: code-review`.